**Q: I want to build a watchdog that treats "session `running`, zero active threads" as a hang and alerts on-call. The agent uses dynamic workflows in Claude Managed Agents. Sensible rule?**

That rule would raise false alarms. A workflow run is the background execution of a program that the agent wrote to coordinate other agents, each in its own session thread. In Claude Managed Agents (beta, header `managed-agents-2026-04-01`), you should expect the session to stay `running` for as long as a run is running, including stretches when none of the run's threads is working.

The state that involves your client looks different. When no thread is working and a thread waits on your client, the session goes `idle` with the stop reason `requires_action`.